**Q: I signed in to Google Cloud through `/login` in Claude Code, using my company's in-app sign-in. Does an MCP server or a hook that calls Google Cloud now run under that sign-in too?**

No. The in-app cloud provider sign-in that your organization sets up in the Enterprise Admin Console isn't passed on to commands, hooks, or MCP servers that Claude Code runs. For Google Cloud, these use your own Google Cloud credentials, if there are any on the computer.

So two sets of credentials can be in play in one session. Your own credentials, such as a `gcloud` login or a key file, no longer sign model requests, but a command that Claude Code runs, a hook, or an MCP server still relies on them.